"Active holds" is the first section of the report template that `/legal-hold --status` uses in the litigation-legal plugin of Anthropic's claude-for-legal repository. It is a table with one row per matter, showing the issue date, last refresh, next refresh, number of custodians (the people told to preserve material) and a status of ok, refresh due or overdue.

```markdown
## Active holds

| Matter | Issued | Last refresh | Next refresh | Custodians | Status |
|---|---|---|---|---|---|
| [slug] | [date] | [date] | [date] | [N] | [ok / ⚠️ refresh due / ❌ overdue] |
```